`\$5,000` and `USD 5,000` are the two forms to use for a dollar amount below the frontmatter of a custom skill's `SKILL.md` in Claude Desktop on third-party (3P) and Claude Code. In the first form, a backslash precedes the dollar sign, and both products remove it. That backslash must be kept out of the `description` field. The second form has no dollar sign at all, and Claude's output can then say USD too. Either one stops `$5` from being treated as an argument placeholder.

```markdown
\$5,000
USD 5,000
```